Students at a coding bootcamp chat with a mentor bot on `claude-opus-5-6`. Its developer built a keyword list ("latest", "today", "new") to decide which messages get internet access, and the list keeps misfiring.

With the web search tool in the Messages API request's `tools`, Claude makes that judgment from the prompt. It searches when a request depends on information that is current, changing or outside its training data: news, announcements, prices, rates, scores, statistics, or organizations, people and products that might have changed. An explicit "look this up" also triggers a search.

It answers directly on stable knowledge such as established facts, math, science fundamentals and coding concepts, and for creative writing, brainstorming, greetings and analysis of content already in the conversation. "Explain recursion" or "review my pasted function" needs no search, while "what did this framework's team announce this week?" does. The system prompt can shift this tendency either way.